# Troubleshooting: Claude asked to navigate, but no page loaded

**Symptom.** A Messages API request with the browser use tool succeeds, yet no browser opens and Claude gives no answer about the site.

**Likely cause.** Anthropic does not run browser actions for this tool. Every call Claude makes has to be carried out by your application against its own browser automation. The component that drives the browser and produces the results is called the executor, and if it is missing or never invoked, nothing happens.

**Check the request.** The `tools` array needs one entry with a type and no `name`:

```json
{"type": "browser_toolset_20260801"}
```

**Check the response.** A `stop_reason` of `"tool_use"` means Claude is waiting for you. The content holds one or more `tool_use` blocks. In each, `name` identifies a member tool (one of the individual actions in the toolset) and `toolset_name` is `"browser"`:

```json
{
  "type": "tool_use",
  "id": "toolu_01NRLabsLyVHZPKxbKvkfSMn",
  "name": "navigate",
  "toolset_name": "browser",
  "input": { "url": "https://example.com/docs" }
}
```

**Fix.** Pass each block to the executor in the order received. Then send a new request whose `user` message contains one `tool_result` per block. Set `tool_use_id` to the block's `id` and repeat `"toolset_name": "browser"` on every result. If the turn contained two calls, send two results, because the API rejects the next request when a call goes unanswered.

**A different cause to rule out.** The browser use tool is not currently available in Claude Managed Agents. An agent built there cannot use it, so run the loop in your own application with the Messages API.